Twelve headed parts make up the memo that records how a served subpoena was triaged in Anthropic's claude-for-legal litigation-legal plugin. They run from key fields, categories sought, custodians or systems likely implicated and a portfolio cross-check, through scope and burden analysis, privilege analysis, an objections framework and a compliance plan, to deadlines, immediate actions, a recommendation and citation verification. Above them, a header records the slug, served date, entity served, incoming file and a classification of third-party-docs, third-party-depo, party, CID (civil investigative demand) or grand-jury. This layout is the subpoena-triage skill's `triage.md` template.